**Can I really get an approval flow out of Major just by chatting, with no engineering ticket?**

According to Major's listing on the Claude Marketplace, yes. The listing says users can chat their way to internal apps, and approval flows are one of its three examples, together with trackers and portals. It also says this happens "without waiting on engineering". Claude powers the builder in Major. IT remains involved all the same, because Major is described as a governed platform where IT controls what gets built and who uses it.